Input images are not always clean: one arrives flipped, another is out of focus, a third is full of noise. Handling these three kinds of degraded image can involve tools, specifically a bash tool and a crop tool. Claude Fable 5 is trained to use exactly those tools for that purpose, one element of its stronger vision relative to Claude Opus 4.8.